A Console Admin API key cannot change telemetry destinations on the Claude API: the API always refuses it for that purpose. By default, the API refuses other API keys as well. A telemetry destination is the record that tells the Claude API which OTLP endpoint receives its OpenTelemetry spans and how to authenticate there. To add one through the Admin API, sign in to the `ant` CLI as an admin, or send an `org:admin` token that belongs to a service account with the admin role.